Tool search loads and expands a client toolset (`computer_toolset_20260801` or `browser_toolset_20260801`, Claude Messages API) as one definition. For that reason `defer_loading`, which holds a tool back until it is loaded on demand, goes on each member in `configs`, with the same value for every enabled member. Setting it on the entry or mixing values returns an `invalid_request_error`. When all enabled members defer, include a tool search tool that isn't deferred in the same request. Place `cache_control` on a non-deferred tool, not on the toolset entry, because deferred definitions aren't part of the cached prefix.